The iOS WKWebView lifecycle in the virtual-agent skill of the Zoom plugin for Claude ends with a cleanup step. Its seventh and final item reads "Remove message handlers during teardown." This step is the counterpart of step three, where message handlers are registered before navigation. The plugin is partner-built and sits in Anthropic's knowledge-work-plugins GitHub repository.